**Q: New to Claude Code here. `/goal` won't run on my machine, and `/hooks` shows a notice where I expected my list of hooks. Are those related?**

They likely share a cause. The `/goal` command depends on hooks, and two settings can take it away. It can't run while your organization's managed settings have `allowManagedHooksOnly` set, the key that restricts execution to organization-deployed hooks. It also can't run while hooks are disabled with `disableAllHooks`.

The `/hooks` menu shows a notice in place of your hooks while hooks are disabled, which points to `disableAllHooks`. That key is allowed in any settings file, so check your user, project, and local settings for `"disableAllHooks": true`. If managed settings are the origin, your administrator has to change it.